For work on the Together AI platform that involves inference, training or embeddings, the Claude marketplace lists a plugin of Agent Skills. The same plugin also reaches audio, video, images, function calling, and infrastructure. Its name is Together AI Skills, and its marketplace page is claude.com/marketplace/plugins/togetherai-skills.